The `login` command of `cma-server-admin` takes the URL of a self-hosted Claude Managed Agents server, and a developer runs it from the top of the extracted archive:

```bash
./cma-server-admin login https://cma.example.com
```

It does two things in order. First it opens the identity provider's sign-in page in a browser. Then it writes a profile for the `ant` CLI under the name `cma-server`. The administrator must already have registered an application in the provider and added it to the server's issuer entry.